Anyone copying code from "Finetuning Claude 3 Haiku on Bedrock", the Claude Cookbook tutorial of August 19, 2024, should notice that the base model in the code differs from the one in the title. The foundation-model ARN it uses is `arn:aws:bedrock:us-east-1::foundation-model/anthropic.claude-haiku-4-5-20251001-v1:0:200k`. An ARN of this kind is how the tutorial selects the model that the Amazon Bedrock job finetunes. When the Python `boto3` code calls `create_model_customization_job`, the ARN goes in the `baseModelIdentifier` argument.